**Version checklist for Claude apps gateway spend limits**

Several spend limit behaviors on a Claude apps gateway depend on the version that the gateway runs.

**v2.1.218 or later.** The usage meter, which prices each request, can use list price for a mapped `models[].id` when the upstream string names no model, as with an Amazon Bedrock application-inference-profile ARN or a Microsoft Foundry deployment name. This is the third choice. Ahead of it comes list price for an upstream model ID that the Claude Code cost table recognizes, in Anthropic, Amazon Bedrock, Google Cloud's Agent Platform, or Microsoft Foundry form. An ID that the meter cannot place at all is charged $5/$25 per million input/output tokens, the unknown-model tier, so that it is never free; the gateway warns at boot and once per ID at runtime.

**v2.1.225.** Before this version, a blocked developer received only `spend limit reached`, without a period, a reset time, or a `retry-after` header.

**v2.1.227 or later.** A matching `pricing.overrides` row for the serving upstream takes first place in rate selection. The setting `pricing.multiplier` also needs this version on the gateway server. It scales the amount whichever rate was chosen, and its default is `1`.

**v2.1.316 or later, on each replica.** Pooled budgets become available, giving a whole group one monthly budget. Ordinary group and organization caps are per-seat defaults that each member inherits.

**v2.1.319.** Before this version, the gateway server's block message named the period and reset time, for example `spend limit reached (daily; resets 2026-08-08 00:00 UTC)`.